**Decision guide: classic or new-version project on a Claude Team or Enterprise plan**

Claude projects come in a classic version and a new version that is in beta. On Team and Enterprise plans, three questions help settle which one to use.

**1. Do colleagues need access?**
If so, use a classic project. Sharing with other members of the organization is a Team and Enterprise feature that works only for classic projects, where several members can contribute documents, create chats, and work together. A project on the new version can't be shared with other members.

**2. Do you want Claude to run work in parallel while you're away?**
The new version fits this need. The project is one conversation in which you say what you need as it occurs to you. Claude breaks the work into parallel threads that run in the cloud, tells you what is finished and what is waiting on you, and the threads continue after you close your laptop. Each thread starts with the project's instructions, and cloud threads also start with its files, repositories, and memory. The files you add and the files Claude produces are gathered in Context.

**3. Is the new version on for your organization?**
Owners control that. To check, click "New project" in chat or Cowork: if you have the beta, a Project coordinator switch appears.

Existing Team and Enterprise projects stay on the current version unless their creator upgrades them. Before upgrading one, remember that new-version projects can't be shared.